**Two beta names seem to cover changing Claude's tools mid-conversation. Are they interchangeable?**

Not quite. `mid-conversation-tool-changes-2026-07-01` covers changes by reference. `inline-tools-2026-09-15` covers changes by value or by reference, and it's offered on the Claude API, Claude Platform on AWS, Claude Models on Google Cloud (Anthropic managed) and Microsoft Foundry.

Mid-conversation tool changes are also in beta on Vertex AI and Amazon Bedrock. Per the docs, Bedrock's InvokeModel API doesn't carry them, and Claude Fable 5.2 and Mythos 5.2 aren't listed for them on Bedrock.

Model support matches mid-conversation system messages: Claude Opus 4.8, 5, 5.5 and 5.6; Fable 5, 5.1 and 5.2; Mythos 5, 5.1 and 5.2; Sonnet 5.5 and 5.6; and Haiku 5.5. Claude Sonnet 5 is excluded.